**Q: Solo author here. How do I catch problems in my Agent Skill that my own habits never expose?**

Put it in other people's hands. Share the Agent Skill with teammates and observe how they use it, then incorporate their feedback to address gaps in your own usage patterns. Three questions are worth asking them:

1. Does the Skill activate when expected?
2. Are the instructions clear?
3. What's missing?

If teammates report that the Skill doesn't activate when it should, look at the `name` and `description` in its metadata. Claude uses those two values when determining whether to trigger the Skill for the current task, so they should clearly describe what the Skill does and when it should be used.